Before handing over a task that depends on an outside service, such as a data warehouse, a Slack user may want to know whether Claude can reach it from where they are. The answer begins with the current channel, and nothing gets it faster than posting the question there: `@Claude what can you access from this channel?` The mention guarantees that Claude picks the message up. This is how a member checks access in Claude Tag, the Slack product on Team and Enterprise plans.